A climbing gym network added its own touches to a one-host deployment of its class-scheduling agents: an extra Compose file and a few files mounted into the containers. In a trial upgrade from 0.15.0 to 0.20.0, the new stack behaves as if those files were never there.

Names and defaults changed in self-hosted Claude Managed Agents after release 0.15.0. A Docker Compose deployment with its own Compose files or mounted files must update the earlier Compose paths when it upgrades from 0.15.0 or earlier. Otherwise, the new stack doesn't find the files.

The gym's developer goes through each custom Compose file and each mount and updates the earlier paths before the real upgrade. Extra Compose files also belong in `COMPOSE_FILE` in the terminal used for Compose commands.